Participants in the "Ship Your First Managed Agent" workshop type requests in their own words, so Claude Code has to read intent. Asking to "start" leads to Part 1, asking to "add multiagent" to Part 2, "make it remember" to Part 3 and "add the report" to Part 4. Longer versions work too: "get the agent online", "give it a team of investigators", "give it memory" and "let it write a postmortem PDF". A bare "next" points to whichever unfinished stub part has the lowest number. This mapping comes from a table in the workshop's CLAUDE.md in anthropics/cwc-workshops.